A platform engineer wants an agent to trigger work that his own code performs, and he asks where that code is supposed to live. In Anthropic's Research Desk workshop (anthropics/cwc-workshops), the lesson is that a Claude Managed Agents custom tool is a name plus a JSON schema, and the developer's own server does the work. Two stubs cover it. TODO(workshop-4), in `src/lib/provision.ts`, defines `dispatch_analysts` for the head-of-research agent: a name, a description of when to use it, and a schema with `tickers` and an optional `focus`. No implementation goes there. TODO(workshop-7), in `src/lib/orchestrator.ts`, answers the `agent.custom_tool_use` event with a `user.custom_tool_result` event. That answer is needed because in the `requires_action` state the platform waits on his server.